For a command-line tool in an agent's sandbox to make authenticated API calls, it needs a key. A developer supplies three things: the API key itself, the name of an environment variable, and the domains that key is allowed to reach. Registering these in a Claude Managed Agents vault makes the key usable by installed CLIs.